Removing an end customer's user profile from Claude Platform is permanent, so confirm that you have the right `uprof_` ID first. A successful removal echoes the ID back and is marked `"type": "user_profile_deleted"`. The HTTP request is `DELETE /v1/user_profiles/{id}`, and the Python SDK sends it from an `anthropic.Anthropic()` client through `client.user_profiles.delete`, with the ID in `profile_id`:

```python
client = anthropic.Anthropic()
deleted = client.user_profiles.delete(profile_id)
print(deleted.id)
```